**I assumed /build-dashboard fixes the layout at four KPI columns and two chart columns. Does it?**

It doesn't fix the counts in its default rules. The `/build-dashboard` skill in Anthropic's Data Analyst plugin uses CSS Grid with `auto-fit`, so the number of columns follows the available width. KPI cards, the headline-number tiles, have a 200px minimum, and charts have a 400px minimum.

```css
.kpi-row {
    display: grid;
    grid-template-columns: repeat(auto-fit, minmax(200px, 1fr));
}

.chart-row {
    display: grid;
    grid-template-columns: repeat(auto-fit, minmax(400px, 1fr));
}

.chart-container canvas {
    max-height: 300px;
}
```

Each chart canvas is capped at 300px in height. At 768px and narrower, a media query overrides both grids with two KPI columns and one chart column.